Whether a Claude Code plugin update breaks compatibility, adds a feature or fixes a bug is signaled by one of three numbers. Breaking or incompatible API changes belong to MAJOR, backward-compatible new functionality to MINOR, and backward-compatible bug fixes to PATCH. A plugin in initial development carries `"0.1.0"`, while its first stable release carries `"1.0.0"`. Anthropic's plugin-dev manifest reference gives these semantic versioning guidelines for the `version` field of `plugin.json`.

```json
{
  "version": "0.1.0"
}
```